Version 1.x of `anthropic`, the Python SDK for the Claude API, is a deliberately small step from the last 0.x release. No method was restructured between the two, and 1.x requires no new coding pattern. The changes lie elsewhere: long-deprecated surface was removed, the HTTP layer moved to `httpx2`, and the minimum Python version became 3.10.